**My plugin is live in Anthropic's directory. Do I have to fill out a new submission for each release?**

No, you release the way you already do. When the submission follows a branch, merge to that tracked branch; the directory picks up the commit and checks it. When it follows a tag, you ship a new version by changing the tag: edit **Tracked branch or tag** on the plugin's **Settings** tab in the developer portal and select **Save**.

Check your `plugin.json` too. If it sets `version`, raise that value with every release. A new version that passes is then published according to the plugin's publish setting.